A developer supporting an HR team is automating two chores: adding a Zoom account for each new hire and correcting a person's department after a transfer.

Both are mutations, GraphQL operations that change data, and the partner-built Zoom plugin in Anthropic's knowledge-work-plugins repository shows them in its Zoom GraphQL API (Beta) reference. Creating a user calls `createUser` with an input of type `UserCreateInput!`:

```graphql
mutation CreateUser($input: UserCreateInput!) {
  createUser(input: $input) { id email firstName lastName type }
}
```

The sample variables set `action` to `"CUST_CREATE"` and supply a `userInfo` object:

```json
{
  "input": {
    "action": "CUST_CREATE",
    "userInfo": {
      "email": "newuser@example.com",
      "firstName": "John",
      "lastName": "Doe",
      "type": "BASIC"
    }
  }
}
```

A transfer uses `updateUser`, which takes the user's ID and an input of type `UserUpdateInput!`. The sample input sets `firstName` to `"Jonathan"` and `department` to `"Engineering"`.

```graphql
mutation UpdateUser($userId: ID!, $input: UserUpdateInput!) {
  updateUser(id: $userId, input: $input) { id firstName lastName department }
}
```